`k12-lesson-plan-creation` is an agent skill in Anthropic's GitHub repository anthropics/k12-teacher-skills that builds classroom-ready, standards-aligned lesson plans. Its social studies reference file, `references/social_studies.md`, sets adjustments for four grade bands: K–2, 3–5, 6–8 and 9–12. Each band gets guidance on five things: how background knowledge is delivered, which source types students use, how analysis questions are handled, what the exit ticket (the end-of-lesson response) looks like, and how vocabulary is treated. These adjustments apply throughout the lesson.